The code execution tool is a prerequisite for using Agent Skills through the Claude API. Agent Skills are directories of instructions, scripts and resources that Claude reads and runs, and they run inside that tool's container. A Messages API request that lists Skills in `container.skills` therefore also includes the code execution tool. The requirement holds for pre-built Skills and custom Skills alike.